**New to this gem. What should I catch when a Claude request goes wrong in Ruby, and can I see the low-level reason for a network problem?**

Catch `Anthropic::Errors::APIError`. The Anthropic Ruby SDK raises a subclass of it in two situations: when it can't connect to the Claude API, and when the API returns an error response with a 4xx or 5xx status.

For network trouble, rescue `Anthropic::Errors::APIConnectionError` first and read `cause`, which holds the underlying exception. `APITimeoutError` is a subclass of `APIConnectionError`, so the same clause covers timeouts, and `cause` explains those too.

```ruby
anthropic = Anthropic::Client.new

begin
  anthropic.messages.create(
    max_tokens: 1024,
    messages: [{role: "user", content: "Hello, Claude"}],
    model: Anthropic::Model::CLAUDE_OPUS_5_6
  )
rescue Anthropic::Errors::APIConnectionError => e
  warn e.cause.inspect
rescue Anthropic::Errors::APIError => e
  warn e.class.name
end
```